**The tool call test in MCP tunnel verification**

The tool call test is the last verification step when setting up an HTTP forward proxy for a Claude Enterprise MCP tunnel. It comes after searching the tunnel client's log for `relay authenticated`, the message showing that Anthropic accepted the connect token. If the log output differs from what is expected, troubleshoot the connection first, and then test the tunnel with a tool call. The order is the same on Helm and Docker Compose.